**Federation access tokens are one accepted credential among others**

A Workload Identity Federation access token, obtained by exchanging a workload's identity token, authenticates a request that creates a Claude Managed Agents session (beta). It is one option and not a requirement. The Claude API accepts other credentials too, and an API key is one of them, so a session for a self-hosted environment can be created without setting up federation.